An investor is weighing a stake in a meal delivery company. While drafting her notes in Claude, she wants to check how the company stacks up against its competitors, and she is unsure whether a web data plugin is meant only for marketing teams.

The Similarweb plugin's listing in the Claude marketplace includes her role. It names four kinds of intended users: marketers, analysts, investors, and strategists. For any of them, the listing says, Similarweb helps "turn competitive questions into answers instantly." It also says users get real-time insights without switching tools, which speaks to her wish to stay where she is already writing. With the plugin added to Claude, she would ask her competitive question there as a prompt.